**A cleanup job can cut a run short**

A scheduled cleanup that removes old Claude Managed Agents sessions (beta) can end work in progress, because the server might accept its request despite an open dynamic workflow run. Skip any session whose run output you still need. If the job deletes and the delete goes through, expect no `workflow_run` event about the endings. If it archives and the archive goes through, every run that was open finishes with `result.type: "stopped"`.